Kofi is writing a client that shows results from the Rust weather server in the Model Context Protocol (MCP) tutorial. He wants one table for warnings and one card for the outlook, and he needs to know which JSON shape each tool sends back.

The two tools differ. `get_alerts` returns its structured content (the JSON that accompanies the text) as an array of `Alert` items. Each item has five string fields: `event`, `area`, `severity`, `description` and `instructions`. MCP revision 2026-07-28 is the first to allow such a top-level array.

`get_forecast` returns one object:

```rust
pub struct Forecast {
    latitude: f32,
    longitude: f32,
    periods: Vec<Period>,
}
```

Its `periods` list is ordered soonest first, so Kofi can take the first entry for his card without sorting. Each `Period` carries `name`, `temperature`, `temperature_unit`, `wind_speed`, `wind_direction` and `detailed_forecast`.